A top-level effort change or a newly added tool, made partway through a cached session, forces tokens already in the prompt cache to be written again. In Anthropic's August 24, 2026 triage-agent test on Claude Sonnet 5 with the 5-minute cache, sessions made the two changes at requests 12 and 17. The switch from low to default effort rewrote 39,000 cached tokens, and the added tool rewrote 60,000. Cache reads made up 85% of prompt tokens in those sessions, compared with 91% in sessions that changed nothing.